**`rewind_files()` on a resumed session in the Python Claude Agent SDK**

`client.rewind_files(checkpoint_id)` restores an agent's tracked files to a checkpoint, which is identified by a user message UUID captured earlier. To call it after the original run, resume the saved session in a new client with checkpointing enabled:

```python
async with ClaudeSDKClient(
    ClaudeAgentOptions(enable_file_checkpointing=True, resume=session_id)
) as client:
    await client.query("")
    async for message in client.receive_response():
        await client.rewind_files(checkpoint_id)
        break
```

The empty prompt opens the connection, and `break` leaves the loop after the rewind. Conversation history is unaffected. The original session must also have had file checkpointing enabled.